Conference attendees close their laptops mid-task, so an event-scheduling desktop app has to pick up its Claude agent's work after waking. The developer knows three things are needed, namely a live feed, the current state and a record of what was missed, but not which to fetch first.

For Claude Managed Agents (beta) in the C# SDK, the stream comes first, then the status, then the history:

```csharp
var events = client.Beta.Sessions.Events;
using var stream = await events.WithRawResponse.StreamStreaming(session.ID);
var status = (await client.Beta.Sessions.Retrieve(session.ID)).Status;
var history = (await events.List(session.ID)).Paginate();
```

A stream delivers only the events that come after it opens, so it should be connected before the app looks backward. `WithRawResponse` matters because plain `StreamStreaming` doesn't connect until the code starts reading it. The app doesn't send the user's message again, and when it reads the new stream it skips the event IDs that it has already handled.